Before each request, a weather-briefing service for pilots measures the prompt's size, and both the measurement and the real call tell Claude that it has to use a tool. After the move from Claude Fable 5 to Claude Fable 5.2, even the measurement step fails.

The cause is forced tool choice. Claude Fable 5 accepts the `tool_choice` values `auto`, `none`, `any` and `tool`. On `claude-fable-5-2`, `{type: "any"}` and `{type: "tool", name: "..."}` return a 400 `invalid_request_error`, and the token counting endpoint rejects them the same way. Remove the forced value from both calls, leave `tool_choice` at `auto`, and name the tool in the instruction. The service's closing summary turn, which must not call tools, can stay as it is, because `tool_choice: {"type": "none"}` still works on Claude Fable 5.2.